**`chan_` project IDs**

An ID that starts with `chan_` identifies a claude.ai project in the new projects experience, where the project is one ongoing conversation in which Claude coordinates related work. Anyone who can open the project can copy the ID from its claude.ai URL: it is the part after `/project/` and before any question mark. The beta Admin API project tag endpoints for Claude Enterprise accept a `chan_` ID in the position where a classic project's `claude_proj_` ID goes.